# The shape of a request to Claude Models on Google Cloud (Anthropic managed)

Claude Models on Google Cloud (Anthropic managed) is the Claude API, run by Anthropic and reached through a Google Cloud project. Its endpoints sit under a base URL, and for most routes that URL names three things: the project, a location and a workspace. A workspace is the part of your Anthropic organization that owns resources such as files and batches.

```text
https://claude.googleapis.com/v1/projects/{project}/locations/global/workspaces/{workspace}/invoke
```

The ordinary Claude API path goes on the end, which puts the Messages API at `.../invoke/v1/messages`.

Three groups of routes need no workspace ID: the organization-level routes under `/v1/organizations/`, the user profile routes under `/v1/user_profiles`, and the routes under `/v1/compliance/`. They use a second base URL:

```text
https://claude.googleapis.com/v1/projects/{project}/locations/global/claudeOrganization/invoke
```

The latest version of the SDK client, which is in beta, picks between the two for each request, provided you haven't set the base URL yourself.

Compared with a Claude API request, three things change:

1. **Base URL.** One of the project-scoped URLs above takes the place of `https://api.anthropic.com`.
2. **Authentication.** The request carries a Google access token in an `Authorization: Bearer` header and has no `x-api-key` header.
3. **Workspace.** The ID travels in the URL, so the `anthropic-workspace-id` header is not sent.

The rest matches the Claude API. That includes the `anthropic-version` and `anthropic-beta` headers, the request body, streaming and the response. Request size is an exception, because Messages and Token Counting requests have a lower limit on this offering.